Self-hosted Managed Agents and self-hosted sandboxes answer different needs within Claude Managed Agents. The first fits when you must store agents, sessions, and session history yourself, because that storage is part of the service and this option puts the service on your infrastructure. The second fits when the only requirement is for an agent's tools to run on your infrastructure. In that case Anthropic continues to run the service, and you host just the sandboxes, the isolated workspaces where tools execute.